**Turning an Activity Feed event into bytes for verification**

To check an Access Transparency event against Anthropic's tamper-evident transparency log (in beta), a verifier must reproduce the bytes that the log committed. It takes the event as the Claude Compliance API's Activity Feed returns it, selects the fixed list of required and optional fields belonging to a schema version, serializes them under RFC 8785 (JSON Canonicalization Scheme), and places that version's one byte in front. The result is called a leaf entry, and the fixed field list that the leading byte identifies is called a leaf version.